Direct XML editing means changing a PowerPoint file's OOXML markup itself, without going through the python-pptx library. The pitch-deck skill's PowerPoint XML Reference in anthropics/financial-services permits it in only three cases. The first is modifying properties of existing elements that python-pptx doesn't expose. The second is fine-tuning cell formatting after a table has been created with python-pptx. The third is adjusting specific shape properties that are not available through the python-pptx API.